Austin Lau's Figma plugin began with a plain-language prompt to Claude Code. The Anthropic growth marketer wrote: "Claude, I'm working in Figma. I really want to be able to solve this challenge of this repetitive copy and pasting. Can you help me build a Figma plugin to help me solve my challenge?" Claude researched how best to build a plugin and what the limitations were, then started prototyping. After some troubleshooting, Austin had a working plugin installed in Figma.